# How to connect Google Drive, Calendar, or Gmail to Claude Tag with Google sign-in

These steps are for an admin adding a shared Google connector to Claude Tag by signing in to Google (OAuth).

**1. Prepare a dedicated Google account.** Use an account such as `claude@yourcompany.example.com` and not your own. The connector is shared, so anyone in a channel where it is on can ask Claude to read whatever the account can see in Drive, Calendar, and Gmail. A dedicated account begins with no access, and its activity shows up under a separate identity in Google's audit log.

**2. Share content with that account.** The connector reaches exactly what the signed-in account can see. In Google, share the folders and calendars that Claude needs, and do it before you test.

**3. Decide where the connector should be on.** The first credential added for a service from the **Claude's connectors** tab turns on in every workspace and channel the moment it is saved. If you want narrower reach, look into where a new connector applies before you sign in, because approving the consent screen saves the credential.

**4. Open the form.** Go to **Organization settings > Claude Tag > Claude's connectors**, click **Add**, and pick **Google Drive**, **Google Calendar**, or **Gmail**. The form shows the Google hosts that the connector can reach. It offers no scopes to choose.

**5. Sign in.** Click **Sign in with Google Drive**, **Sign in with Google Calendar**, or **Sign in with Gmail**, depending on the entry you picked. Approve the Google consent screen, and the credential is saved.